Workloads that run under zero data retention on Claude Platform do not have to give up reasoning between tool calls. On the `/v1/messages` endpoint that capability is eligible, subject to one exception worth checking against the chosen model: Covered Models come with restrictions. The feature in question, where each agent step builds on what the last tool result showed, goes by the name interleaved thinking.